**Q: Suppose the thing I committed to, say my cell type, stops being workable halfway through. How does the bio-research plugin have you prepare for that?**

Scenario Planning, Phase 7 of the Parameter Fixation Strategy reference in Anthropic's bio-research plugin, addresses this case in advance. For each fixed parameter, meaning each project choice you have decided must stay, you plan what happens if it becomes untenable by writing down four things:

- **Why it's fixed:** your reason for the commitment.
- **Risk if this fails:** what breaks.
- **Contingency:** what you could float instead.
- **Alternative project:** what the work would be if you fixed something else.

The template supplies these four fields for Fixed Parameter 1 and again for Fixed Parameter 2.